Noor's data-seeding script prints thousands of lines that she doesn't want Claude to wade through, though the script itself still has to run.

In a Claude Code mod, a `tool.call` hook can withhold a result by returning `{ deny: reason }` after `await next(e)`. Claude then reads the reason in place of what `next` returned:

```javascript
on('tool.call', { tool: 'Bash' }, async ($, e, next) => {
  const result = await next(e)
  if (!e.command.includes('npm run seed')) return result
  return { deny: 'The seed output is hidden. Query the database to check the data.' }
})
```

If the tool ran, this late deny only keeps its result from Claude and undoes nothing: the database stays seeded. When the tool ran and succeeded, the reason follows a note such as `Bash ran, and a plugin withheld its result:`. Stopping a command from running requires returning `deny` without calling `next`.